Always allow, the setting that lets Claude use a tool without asking first, is limited for 11 Microsoft 365 connector tools on Team and Enterprise plans: `outlook_send_mail`, `outlook_forward_mail`, `outlook_send_draft`, `outlook_create_event`, `outlook_update_event`, `outlook_delete_event`, `outlook_respond_to_event`, `outlook_set_vacation`, `teams_send_chat_message`, `teams_send_channel_message`, and `teams_reply_channel_message`. Users can't choose it unless an admin set that tool to Always allow on or after November 9, 2026, or the organization first added the connector after that date. Neither exception applies to organizations that have enabled HIPAA. Users on Free, Pro, Max, and Ultra plans can choose Always allow for these tools.